Whether a still-running tool call gets stored by the Claude API depends on one thing: the presence of a message thread. With no `thread` on the `/v1/messages` request, the running call introduces no extra storage. On a thread, the whole conversation, running calls and all, falls under the thread's own retention, and threads are not eligible for zero data retention (ZDR). This describes async tools, which cover the wait tool and `status: "running"` tool results. They are ZDR eligible on their own and are not HIPAA eligible.